**`client.beta.messages` versus `client.messages` for tools and skills**

`client.beta.messages` is where the Claude SDKs type the `tool_addition` and `tool_removal` blocks of mid-conversation tool changes, a beta feature that adds or removes tools between turns. Agent Skills on the Messages API, which are packaged task instructions and files that Claude loads when relevant, use the non-beta method `client.messages.create(...)` and need no beta header.